**Keeping new model releases blocked in Claude Code until they are approved**

Some teams approve every model before anyone uses it. For such a team, Anthropic suggests a Claude Code configuration under which a newly released model remains blocked until an admin adds it to `availableModels`, the list of allowed models. This works because an entry in that list then permits the one version it names and no other. The behavior is turned on in managed settings by giving `availableModelsMatch` the value `exact`.